**Where to read the specific cause of a failed request**

Many failures of a create-message call on the beta Claude Messages API share one HTTP status; `tool_name_conflict` and `resumption_token_invalid`, for example, are both 400. Any method can return the general HTTP errors as well. To see which specific code applies, a client looks in the response body, where the code is the value of `error.details.error_code`.